**Q: When a participant disappears from a meeting in the Zoom web SDK, can I tell whether they left, got removed, or the host ended it?**

A: The `onUserLeave` event in Client View, the full-page option of the Zoom Meeting SDK for Web, gives the reason in `data.reasonCode`:

```javascript
ZoomMtg.inMeetingServiceListener('onUserLeave', (data) => {
  console.log('User left:', data);
});
```

The Zoom plugin's zoom-meeting-sdk-web skill lists nine values:

- 0: OTHER
- 1: HOST_ENDED_MEETING
- 2: SELF_LEAVE_FROM_IN_MEETING
- 3: SELF_LEAVE_FROM_WAITING_ROOM
- 4: SELF_LEAVE_FROM_WAITING_FOR_HOST_START
- 5: MEETING_TRANSFER
- 6: KICK_OUT_FROM_MEETING
- 7: KICK_OUT_FROM_WAITING_ROOM
- 8: LEAVE_FROM_DISCLAIMER

For your three cases, code 1 is the host ending the meeting, codes 2, 3 and 4 are the self-leave reasons, and codes 6 and 7 are the kick-out reasons.